# How to Move a Team's Claude Desktop Work Onto Remote Machines

An SSH session runs Claude Code on a remote machine and uses the Claude Desktop app as its interface. It fits code kept on cloud VMs, in dev containers, or on servers with particular hardware or dependencies. An administrator on a Team or Enterprise plan can make this the normal path with four managed settings.

1. **Supply the connections.** Define them in `sshConfigs`, and they show up in the environment selector. Users cannot remove a managed connection, and the one field they may edit is their own **Worktree folder**.
2. **Limit the hosts.** List patterns in `sshHostAllowlist`. SSH sessions are then restricted to hosts whose resolved hostname matches one of them.
3. **Switch off sessions on the device.** `disableDesktopLocalSessions` ends Code sessions that run locally, while SSH sessions to other hosts and cloud sessions remain. It needs Claude Desktop v1.37937.0 or later.
4. **Stop password saving, if wanted.** With `disableSshSavedPasswords`, Desktop no longer offers to remember SSH passwords and doesn't use saved ones to connect. Passwords already saved are not deleted. It needs v1.49585.0 or later.

Steps 3 and 4 take the JSON boolean `true`:

```json
{
  "disableDesktopLocalSessions": true,
  "disableSshSavedPasswords": true
}
```

The keys in steps 2 to 4 are read from managed settings only, so a project or user settings file cannot set them. An organization that uses server-managed settings sets each of the three in both places, there and in the managed settings on the computer, and keeps the allowlist identical in the two.